Picture this mismatch: retrieving an end customer's user profile from the Claude API gives a `404`, yet an inference request carrying the same `uprof_` ID still succeeds. That is expected for up to roughly 10 minutes following a user profile delete. Later, the same inference request gets a `400` on platforms that check the ID on every request. Remove the ID from your requests on every platform once you've called `DELETE /v1/user_profiles/{id}`.